**Reasoning dropped one turn after the edit**

In `"drop_block"` mode, a Claude Fable 5.1 request can report `prefix_binding_mismatch` although its history adds nothing unusual to the previous request's. In `"error"` mode the same request gets a 400. One explanation is that the previous request went to an older model that could not read the `thinking` blocks and changed earlier content at the same time. That older model's turn never compared the history, so the change first surfaces when Claude Fable 5.1 reads its blocks again. This is an edit hidden by a downgrade under preserved thinking.